**Q: How far can I trust the dates the ip-legal portfolio skill calculates? I'd like to calendar them directly.**

Confirm them first. The portfolio skill in claude-for-legal's ip-legal plugin treats computed deadlines as reference only, because its rules reflect publicly available requirements as of its build date, and office requirements, grace periods, fee structures and maintenance schedules change. It tells Claude to end every output by directing you to verify against the relevant registry before filing or paying. The registries it names include USPTO TSDR / Patent Center, WIPO Madrid Monitor / Patentscope, EUIPO eSearch and UKIPO online records.

Its stated reasoning is that "a docketed-but-wrong deadline is worse than an undocketed one: it creates false confidence." It adds that "no deadline soon" outputs especially deserve a second look before you rely on them.